Nobody at a small board-game publisher wants to operate another public web service. Their rules-question bot has a SPIFFE identity and must call the Claude API, and its developer wonders whether Anthropic can simply be handed the keys that verify the bot's tokens.

It can, through `inline` mode in Workload Identity Federation (WIF). A federation issuer normally set up in `discovery` mode has Anthropic read an OIDC discovery document at a public HTTPS URL. `inline` mode is the alternative: the developer exports the trust domain's JSON Web Key Set (JWKS) and registers it directly with the federation issuer.

The remaining requirements still hold. The bot uses a JWT-SVID, since X.509-SVIDs are not accepted, and requests the audience `https://api.anthropic.com`. The token's `iss` equals the registered `issuer_url`, `iat` is present, and a federation rule matches the bot's SPIFFE ID.